Two routes lead a Claude Managed Agents tool call to the same pause. One is `always_ask`. The other is `auto` when no determination was made for that call. Either way the decision falls to the client, so a Go stream loop keeps its confirmation branch even if `always_ask` is never in use. On the streamed event, both routes show up as `EvaluatedPermission` set to `ask`, which the Anthropic Go SDK's beta namespace exposes as `BetaManagedAgentsAgentEvaluatedPermissionAsk`.

```go
event := stream.Current()
needsDecision := event.EvaluatedPermission == anthropic.BetaManagedAgentsAgentEvaluatedPermissionAsk
```